A DevOps engineer, Callum, is writing teardown code in Go for resources that his test run created through the Claude API. Removing an external key worked with a `Delete` call, so he typed the same method name for a federation issuer. The build fails because that method is undefined.

In the Anthropic Go SDK (anthropic-sdk-go), `client.Organization.Federation.Issuers` has an `Archive` method and no `Delete` method. `Archive` takes the context and the issuer's ID as a string. It sends POST, not DELETE, to /v1/organizations/federation_issuers/{federation_issuer_id}/archive.

```go
// client is the SDK client and ctx is a context.Context.
issuer, err := client.Organization.Federation.Issuers.Archive(ctx, federationIssuerID)
if err != nil {
	return err
}
```

The call returns a `*anthropic.FederationIssuer`, the same type that `New`, `Get` and `Update` return for issuers. Callum swaps the `Delete` line in his teardown code for this `Archive` call.